**I created a new bundle while connecting our Google Cloud identity in Claude Tag, clicked connect, and no channel can use it. Did I miss a step?**

Yes. A bundle created in the connect dialog applies nowhere until you choose places for it.

The last step of **Connect a Google Cloud identity** has you pick a bundle from the **Access bundle** list or create one: click **New bundle** if the dialog shows it, enter a **Bundle name**, and click **Create bundle**. Clicking **Connect identity** then creates a connection in that bundle. Each connection applies wherever its bundle applies, so Claude uses the identity only in those channels, within the limits for channels with guests and Slack Connect channels. Choose the places for your new bundle to make the identity available.